Anthropic's guide "Zero Trust for AI Agents" gives architects and engineers a sequence to follow through its three-tier framework. They start at Foundation, the entry tier, then validate their controls, and advance through the tiers as their deployments scale. The guide also advises them to treat what it calls the "impossible vs. tedious" test as a standing question in design reviews.